**I was about to delete our refusal handler, since `"default"` fallback should keep trying models until one answers. Safe?**

Keep the handler. In the Claude API's server-side fallback beta (`server-side-fallback-2026-07-01`), `fallbacks: "default"` selects one model from the refusal's category and goes no deeper. A refusal still reaches you when:

- the selected model also declines, in which case its refusal is the response;
- the category has no recommended model, or is excluded from server-side fallback;
- the API drops models that you can't access and nothing remains for the category. That drop raises no error.

There's also the case where the model you requested has no fallback models at all. The request then runs on that model alone.